Helen is writing a workflow for her fork of Claude for Financial Advisors that drafts a letter a client might read. It also depends on an outside tool that not every advisor at her firm has hooked up. Two design rules in Anthropic's contributing guide cover her case.

First, client-facing output routes through `/compliance`, the plugin's compliance check. Because her skill produces something a client might see, the skill must say so and point at that check.

Second, skills degrade gracefully. A connector is the plugin's link to a third-party system, and when one is not available the skill should fall back to paste or upload rather than failing. For an advisor without the tool connected, Helen's skill should take the material as pasted text or an uploaded file and carry on.